When the actor on an Anthropic Compliance API Security posture activity has the type `system_actor`, its `service` field needs a home in the Open Cybersecurity Schema Framework (OCSF) event. No other actor type gets this mapping. In OCSF 1.9.0 the preferred attribute is `actor.application`, which replaces a deprecated one. That older attribute is the one Anthropic's OCSF 1.6.0 mapping uses: `actor.service` goes to `actor.app_name`.